# Exemption analysis and the recoverable error

A company answering a Data Subject Access Request (DSAR) does not produce or delete everything it holds. An exemption is a legal ground for withholding or keeping an item. In the privacy-legal plugin of Anthropic's claude-for-legal repository, Step 4 of the dsar-response skill instructs Claude on how to analyze them.

Research comes first. For each item, Claude is to identify every exemption that plausibly applies under the regime in scope. The skill's examples are third-party privacy, privilege, trade secret, security, legal obligation to retain, establishment or defense of legal claims, transactional necessity, backup rotation accommodations and freedom of expression. Each requires a pinpoint cite to the controlling statute, regulation or case. Scope differs between jurisdictions and regimes, so currency is verified and uncertainty is flagged.

The skill then divides the labor. Claude proposes exemptions that have a good-faith basis and marks the doubtful ones, but does not shorten the list on a subjective call. The attorney does that before the response leaves. The principle is "Prefer the recoverable error": after material has been disclosed the exemption is functionally gone, while a plausible exemption asserted too broadly can be fixed in review. Each proposal bears this note: "proposed — requires attorney review before asserting. Regulators scrutinize blanket exemption claims, so the attorney narrows this list; the skill does not."

Four questions recur. Does the record hold other people's data that must be redacted before production? Does a specific legal retention obligation block deletion? Is this individual's data under an active litigation hold? Do backup rotation or technical-feasibility accommodations need documenting? Those accommodations are not to serve as a general excuse. Every exemption claimed is documented, because when a regulator asks why something was not deleted, "we had a legal obligation" needs a citation.